SDK tracing, the Anthropic SDK's ability to emit OpenTelemetry spans from your application, supports both the Messages API and Managed Agents on three platforms: the Claude API, Claude Platform on AWS, and Claude Models on Google Cloud (Anthropic managed). On each of the three, both APIs have the status Available, and that status applies to all Claude models.